Getting answers from New Relic data does not require writing the query by hand. A plain-language question can be handed to Claude, which converts it into NRQL, the query language New Relic uses. People who prefer to write their own NRQL can still run it as written. Both routes come with the New Relic connector, the integration in the Claude marketplace that links Claude to a New Relic account.